**Archive Service Account is idempotent**

Archive Service Account, the Claude API endpoint at `POST /v1/organizations/service_accounts/{service_account_id}/archive`, is idempotent, meaning that repeating the call leaves the outcome of the first call unchanged. When the service account (a named non-human identity in the organization) has already been archived, the endpoint returns it with its original `archived_at` timestamp. The time of the repeated request does not replace that value.